Build, pass, receive: calls to the Claude API through the Anthropic Java SDK follow that sequence. The developer builds an instance of a `Params` class and hands it to the matching client method, and the SDK deserializes the response into a Java object when it arrives. Applied to Messages, the method is `client.messages().create(...)`, the returned type is `Message`, and the class to build is `com.anthropic.models.messages.MessageCreateParams`.

```java
AnthropicClient client = AnthropicOkHttpClient.builder()
    .fromEnv()
    .build();

Message reply = client.messages().create(
    MessageCreateParams.builder()
        .maxTokens(1024L)
        .addUserMessage("Hello, Claude")
        .model(Model.CLAUDE_OPUS_5_6)
        .build()
);
```